**Q: A coworker told me server tools like web fetch only work in regular Messages API calls, or else carry a surcharge in batches. Is that right for Claude's Message Batches API?**

Neither claim holds for web fetch. You can include the web fetch tool in Message Batches API requests, and web fetch tool calls made that way are priced the same as those in regular Messages API requests.

There is no batch surcharge for fetching, because the tool has no additional charge on the Claude API. The fetched content that enters the conversation context is billed as tokens. Large pages and PDFs add up across many requests, so consider setting `max_content_tokens` on the tool.